**We request only the `openid` scope to keep things minimal. What do we lose when an unfamiliar `sub` shows up?**

You lose the duplicate check. With Sign in with Claude (a beta service), an ID token whose `sub` claim matches none of your accounts may still belong to someone who already has an account with you. Your app is supposed to search for an account with the same email address so that the person doesn't get a second one, and that search depends on the `email` scope. Request `openid email`.

After the search, read the token's `email_verified` claim to decide what happens next. It has two states only: the value `true`, or no claim at all.